A call-center operator opens and closes branch offices often, and each move changes the network addresses that staff work from. A network engineer wants her provisioning pipeline to keep the Claude Enterprise organization's list of permitted addresses current, and she also wants a status dashboard that only displays it.

The Admin API IP allowlist endpoints, which are in beta, serve both needs. Access depends on scopes, the named permissions on an Enterprise Admin API key. For the dashboard, `read:ip_allowlist` reads the organization's IP allowlist and is all it needs. For the pipeline, `write:ip_allowlist` both reads and replaces the allowlist.

That second scope is an exception: other write scopes on these keys don't cover read endpoints, but this one does. The pipeline can read the current list, work out the new one, and replace it while holding only `write:ip_allowlist`.